The head of IT at a manufacturing company plans to move from one company-wide set of Claude Code rules to rules per team. He has already stored settings for the firmware group and assumes everyone else will keep the company-wide rules as a fallback.

That assumption fails in the Claude Code Managed Settings API. Once an RBAC Group has Claude Code managed settings, switching the organization from `organization` mode to `rbac_groups` mode no longer copies the organization settings into the default settings. Members who are in no RBAC Group listed in `rbac_group_order`, the ordered list of groups, then receive no settings at all.

To avoid the gap, he sets the default settings first and switches modes afterwards. This API is in beta and available only to Claude Enterprise organizations, and each request must include `anthropic-beta: ce-claude-code-managed-settings-2026-10-06`.